**Subdomain** and **Path** are the two fields that address a tunneled MCP server when you create a Claude Managed Agents session in the Claude Console. Subdomain takes the name that your proxy's `routes` map sends to the server, such as `wiki`. Path takes the path the server expects, such as `mcp`. The **Resolves to** line should then show both under the tunnel domain, for example `https://wiki.abcd1234.tunnel.anthropic.com/mcp`. MCP tunnels on Claude Platform are a research preview feature.